**Q: If legal changes a rule, do we pay Claude to re-review everything we already processed with the Claude Cookbook content policy enforcement pipeline?**

Usually not. Re-evaluating existing extractions against a new ruleset version or a what-if scenario is free, since the rule engine never calls a model. The exception is a rule that adds a derived field (a model-judged value, like `signup_bonus_over_1000`) missing from the earlier extraction. Then you re-extract first, as the Python notebook does for its second ruleset, `active_v2`:

```python
fields_v2 = extract_fields(submission, schema, active_v2["derived_fields"], image_path=img_path)
evaluate(
    active_v2["rules"],
    fields_v2,
    {"country": "US", "state": "NJ", "channel": "display", "advertiser_tier": "managed"},
).explain()
```